**Questions and answers on the Clinical Trial Forecast style guide**

These answers describe `prompts/STYLE_GUIDE.md`, the report style guide for the Clinical Trial Forecast skill in Anthropic's anthropics/life-sciences repository.

**Who is Claude told to write for?**
The assumed reader has a pharma development or biostatistics background. Standard terms should be used and need no explanation. The guide names estimand, co-primary, MMRM, attenuation, winner's curse, alpha allocation, mixture prior, conditional power, Monte Carlo interval, non-responder imputation, retrieved-dropout imputation, tipping-point analysis and responder difference in percentage points. The model's private vocabulary is what must stay out.

**Can a figure be cited as "project knowledge"?**
No. The guide says never to launder a number that way and requires the original primary citation to be carried forward. A number also keeps its conditions, its unit and its timepoint wherever it appears.

**Does a design element in the trial's registration count as a fact?**
It counts as the sponsor's disclosure and never as an observed fact. The same holds for the way a press release frames something. The rule, labelled "Facts versus ideas", is that readers can always distinguish a cited fact from the report's estimate, an assumption or the sponsor's plan.

**How does the report present timing or sequencing that it devised itself?**
Such material must never read as though it were standard practice. The method of signalling is left to judgement, and the guide's examples are "we propose", "we estimate" and framing the passage as a plan.

**May copy-editing make the report longer?**
Yes, within a limit. The copy-edit pass may lengthen a part by up to 10% when that is the cost of splitting sentences.